`bytedance-video-upscale` is a QuickDesign video upscaling model that the QuickDesign skill in the claude-plugins-community repository describes as a sibling of the Topaz upscaler `topaz-video-upscale`. The skill calls it similar, but notes that it has a different cost ladder and also carries a `pro_multiplier`. To compare the two models, the skill points to the QuickDesign CLI's cost command, filtered by the upscaling category:

```bash
quickdesign cost --category video_upscale
```